Going by the order of the IDs in the URL, a junior developer named Kofi passes the environment's ID first when he acknowledges or halts a single job. A colleague flags it in code review.

In the Anthropic TypeScript SDK, four beta methods under `client.beta.environments.work` take the work ID, not the environment ID, as the positional argument:

```ts
client.beta.environments.work.retrieve(workID, { ...params });
// GET /v1/environments/{environment_id}/work/{work_id}
client.beta.environments.work.update(workID, { ...params });
// POST /v1/environments/{environment_id}/work/{work_id}
client.beta.environments.work.ack(workID, { ...params });
// POST /v1/environments/{environment_id}/work/{work_id}/ack
client.beta.environments.work.stop(workID, { ...params });
// POST /v1/environments/{environment_id}/work/{work_id}/stop
```

Each of the four returns `BetaSelfHostedWork`. Although `{environment_id}` appears earlier in every path, the call shape is `(workID, { ...params })`. Kofi changes the first argument of his `ack` and `stop` calls to the work ID.